Changing the upcoming request in the middle of an automated tool conversation is supported by the beta tool runner in Anthropic's Go SDK for the Claude API. Step the runner with `NextMessage()` or `All()`, read each message to check it, and make any adjustment through a public field on the runner. That field is named `Params`.